**Q: How do I set medium effort for a computer use call on Sonnet 4.6?**

Anthropic's May 13, 2026 article "Best practices for computer and browser use with Claude" gives a complete example. Adaptive thinking, which lets the model decide how much to reason before acting, is switched on with `thinking={"type": "adaptive"}`. The effort level goes in `output_config`. The call uses the beta messages endpoint with the `computer-use-2025-11-24` beta and the official `computer_20251124` tool at 1280 by 720 pixels:

```python
import anthropic

client = anthropic.Anthropic()

response = client.beta.messages.create(
    model="claude-sonnet-4-6",
    max_tokens=16000,
    betas=["computer-use-2025-11-24"],
    thinking={"type": "adaptive"},
    output_config={"effort": "medium"},
    messages=[...],
    tools=[
        {
            "type": "computer_20251124",
            "name": "computer",
            "display_width_px": 1280,
            "display_height_px": 720,
        }
    ],
)
```

Replace `messages=[...]` with your own conversation.